**Q: Which credential do I need for workspaces, members, and org webhooks in the Anthropic Terraform provider?**

Either of two credentials works for workspaces, workspace members, external keys, and external storage: an `ant` CLI profile with the `org:admin` scope, or an Admin API key.

Organization webhooks accept the same two kinds of credential, with one extra condition on the profile. An Admin API key works for them. A profile works only if it has the `org:admin` scope and is tied to the default workspace. An `org:admin` profile that manages your workspaces therefore still has to meet that second condition before you use it for organization webhooks.